The `ToolAnnotations` interface of the Model Context Protocol (MCP), specification version 2026-07-28, describes a tool to clients through five properties. One is a string, `title`. The other four are booleans: `readOnlyHint`, `destructiveHint`, `idempotentHint` and `openWorldHint`. None of the five is required, and all of them are hints that are not guaranteed to be accurate.

```ts
interface ToolAnnotations {
  title?: string;
  readOnlyHint?: boolean;
  destructiveHint?: boolean;
  idempotentHint?: boolean;
  openWorldHint?: boolean;
}
```